**Should I rush to export our whole transparency log before we stop using Access Transparency? I expect the endpoints to go dark.**

They won't go dark. When an organization disenrolls from Access Transparency, Anthropic deletes nothing, and the transparency log (the beta, append-only signed record of Access Transparency events) stays readable through the same Compliance API endpoints under `https://api.anthropic.com/v1/compliance/transparency_log/`. A disenrolled organization's log is not treated as a missing log, so it continues to be served.

Re-enrolling doesn't reset anything either. If Access Transparency is enabled again later, the same log continues under the same origin string, which never changes for the life of the organization.